Suppose a business has both QuickBooks and Xero connected at month end. Claude is instructed first to ask the owner which of the two holds the books being closed. The second ledger is then consulted only for whatever it alone holds, and no figure is ever added up across the pair. This handling comes from the month-end-prep skill in Anthropic's small-business plugin, where ledgers count as peers and the close can run on any connected one.